# Worked example: a patent-only warranty under `/ip-clause-review`

Suppose a company is receiving a license, governed by US law, that covers patents, copyrights and trade secrets. The licensor's non-infringement warranty reads "does not infringe any patent," and the indemnity covers patent claims while excluding combinations and modifications. This hypothetical shows how the `/ip-clause-review` skill, from the ip-legal plugin in Anthropic's claude-for-legal repository, directs Claude to reason.

**Reading the clauses together.** Step 4 of the skill assumes that IP clauses fail as a system. It runs five comparisons: license grant against licensed scope, warranties against grant, indemnity against warranty, whether termination pulls the license back, and consistency with related statements of work, order forms or side letters. Two of them matter here.

**Finding one.** The warranty stops at patents while the grant extends to copyrights and trade secrets, a mismatch the skill describes as leaving gaps.

**Finding two.** Widening the warranty without widening the indemnity would leave the new coverage unbacked, which the skill calls "a promise without a remedy."

**The exclusions.** The skill lists combinations, modifications and user supply of accused features as standard US patent indemnity exclusions. It adds that their interaction with EU patent law and the UPC is still developing, so the point belongs in the memo's jurisdiction note.

**Choosing the edit.** The skill prefers replacing a word over a phrase and a phrase over a sentence. Next comes restructuring a subclause, for example with "(a)" and "(b)", then replacing a sentence, and a whole clause only when surgical edits would be harder to read than a fresh draft, with the transmittal saying so. Here a phrase is enough: "any patent" becomes "any patent, copyright or trade secret" in both clauses, subject to attorney review.